Anyone checking which model writes the weekly brief in the Field monitor template for Claude Managed Agents will find `claude-opus-5-6`, run at low effort. Both settings are in the YAML frontmatter of the agent definition, directly below the description. They are the nested keys `id` and `effort` of one object, `model`:

```yaml
name: Field monitor
description: Scans software blogs for a topic and writes a weekly what-changed brief.
model:
  id: claude-opus-5-6
  effort: low
```